**Getting a specific tool call from Claude Fable 5.2**

To have Claude Fable 5.2 call a particular tool, ask for it by name in the `user` turn and mark the tool `strict: true` so the call matches its schema. If the application requires the call, place the instruction in a mid-conversation `role: "system"` message on platforms that support those. If the goal was only schema-valid JSON, use JSON outputs. (Organizations with customer-managed encryption keys have neither strict tools nor JSON outputs on this model.) These patterns replace the forced `any` and `tool` settings accepted by Claude Fable 5, leaving this in the request:

```text
tool_choice: {"type": "auto"}
```